The dictation language setting in Claude for iOS or Android controls the preferred language for spoken prompts. To change it, open the side menu and tap the gear, or your initials or photo, to open Settings. Tap "Voice and dictation," then tap "Language" under Dictation, and choose the preferred language. Non-English options are in beta.